Before her kiosk application can join a meeting, Hana's code has to prove its identity to Zoom. The sign-in step sometimes fails, and she wants to tell the on-site technician which kind of failure occurred.

The Zoom Meeting SDK for Windows reports authentication status as an `AuthResult`, which `GetAuthResult()` on `IAuthService` returns. Four values are listed in the Zoom plugin's Windows reference, in Anthropic's knowledge-work-plugins repository. `AUTHRET_SUCCESS` means that authentication was successful. `AUTHRET_KEYORSECRETEMPTY` means that the key or secret is empty. `AUTHRET_JWTTOKENWRONG` means that the JWT token, the credential that `SDKAuth` authenticates with, is invalid. `AUTHRET_OVERTIME` means that the operation timed out.

Hana gives the three failures separate on-screen messages, so that the technician can distinguish an empty credential from a bad token or a timeout.